**The VM service logon right line in the readiness check**

**VM service logon right** is a line in the Claude Desktop readiness check on Windows. It reports whether the `NT VIRTUAL MACHINE\Virtual Machines` group, under which Claude's virtual machine runs, has the **Log on as a service** right. The line reads "SeServiceLogonRight not granted to S-1-5-83-0" or "SeDenyServiceLogonRight is set for S-1-5-83-0" when the group lacks the right or is denied it. Run the check as an administrator on a device that has Virtual Machine Platform enabled. It suits an affected device and, before rollout, a device that your policy applies to.